Claude in Chrome stays off in a HIPAA-ready Claude Enterprise organization while the HIPAA configuration is applied to Claude Code (local mode) and Claude Cowork (local mode). An Owner can enable it in Organization settings > Claude in Chrome. Enabling it makes the feature available to use, but it does not bring Claude in Chrome under Anthropic's Business Associate Agreement (BAA), which excludes it both before and after an Owner turns it on.